A cloud engineer preparing a talk on education technology wants a real example of why a company would reach an AI model through AWS. She is looking for the reasons in the company's own words.

Dolly, which builds a Claude-powered marking and reporting platform for UK teachers, deploys Claude through Amazon Bedrock, the AWS service on which it runs the model. CTO Owen Morgan gave two reasons: “Using Amazon Bedrock ensures we maintain control of data sovereignty and it fits into our existing deployment and monitoring processes.”

The first reason concerns who keeps control of the data; the second is practical, since Bedrock suited how Dolly already deployed and monitored its software. Anthropic's case study of Dolly added that, for schools handling sensitive student data, this level of control was non-negotiable.